**The `/stream` suffix on the session events path**

`/stream`, appended to `/v1/sessions/$SESSION_ID/events`, opens the server-sent events (SSE) stream of a Claude Managed Agents session (beta). The cURL form uses the `-N` flag and the common headers. Dropping the suffix leaves the path that a GET request uses to poll events.

```bash
HEADERS=(
  -H "Content-Type: application/json"
  -H "x-api-key: $ANTHROPIC_API_KEY"
  -H "anthropic-version: 2026-10-21"
  -H "anthropic-beta: managed-agents-2026-04-01"
)

curl -N https://api.anthropic.com/v1/sessions/$SESSION_ID/events/stream \
  "${HEADERS[@]}"
```